Educators who want to introduce AI Fluency to their own students should look at the Teaching AI Fluency course on Claude Academy. Those who want more practice with Delegation, Description, Discernment and Diligence in every context can take AI Fluency: Framework & Foundations, whose completion badge can be shown to colleagues and administrators. A badge is also available from AI Fluency for Educators itself, by way of a short quiz in the lesson after Lesson 4.